Priya maintains a catalog of Claude Code plugins for her design agency. She pushed a fix on Monday, and by Friday nobody had it. She searched for a field she could add to `marketplace.json` so that everyone's copy would refresh by itself.

No such field exists. The feature she wants is Claude Code's background auto-update, the unattended refresh of plugin marketplaces (plugin catalogs) and installed plugins that runs after a session starts. For a marketplace you host, it is off by default, and the catalog file cannot switch it on. Only a user, through `/plugin`, or an admin, through managed settings, can enable it. Priya needs to ask her colleagues to turn it on or ask an admin to set it for them. Even then, a colleague gets a new copy of a plugin only when its computed version changes.